**Q: I do fundamental analysis and usually start from the financial statements. Does the Clear Street plugin expose those, or analyst coverage?**

It lists tools for both. On its Claude marketplace page, the Clear Street plugin names one tool for each of three financial statements: `get_instrument_balance_sheets`, `get_instrument_income_statements` and `get_instrument_cash_flow_statements`. Alongside them are `get_instrument_fundamentals` and, for analyst material, `get_instrument_analyst_reporting`. Events have two tools, `get_instrument_events` and `get_all_instrument_events`. That makes seven tools for instrument financials and events in the Clear Street plugin, which the listing presents as a way to research and analyze stocks and options.